**Go SDK v2: `BetaManagedAgentsTextBlockType` is undefined**

*Upgraded the Claude Go SDK and lost `BetaManagedAgentsTextBlockType` plus `BetaManagedAgentsTextBlockTypeText`. What type do those fields have now?*

They take a type from the `shared/constant` package, the approach `TextBlockParam.Type` was already using. Go SDK v2, the version for Claude API version `2026-10-21`, does this for required fields that can hold only one value and removes their enum types. Nearly every case is the `Type` field of a struct under `client.Beta`: Agents, Deployments, Deployment Runs, Dreams, Environments, Memory Stores, Sessions, User Profiles, and Vaults. Optional fields are exempt, so `BetaManagedAgentsBashToolConfigParams.Type` still has its enum.